The response of List Connector Request Blocks, a beta Claude API endpoint for Claude Enterprise organizations, has two top-level fields: `data`, an array of `BetaConnectorRequestBlock` objects, and `next_page`. Every block holds `type` (always `connector_request_block`), `created_at` and `directory_connector`. An example 200 response with placeholder values:

```json
{
  "data": [
    {
      "created_at": "2019-12-27T18:11:19.117Z",
      "directory_connector": {
        "id": "id",
        "description": "description",
        "directory_url": "directory_url",
        "name": "name",
        "type": "directory_connector",
        "url": "url"
      },
      "type": "connector_request_block"
    }
  ],
  "next_page": "next_page"
}
```